**When Enterprise Frontier Safeguards flags something, I assume the alert includes the offending prompts and responses so my security team can read them?**

It doesn't. When the automated safety monitoring in Anthropic's Enterprise Frontier Safeguards (EFS) finds a risk, it creates a Safety Case for you, the customer, to review, and Safety Cases do not include inputs and outputs. You can read them from your cloud storage or through an API. They can also be integrated with security information and event management systems.